A `customHeadersHelper` command, which Claude Code v2.1.341 or later runs to generate extra HTTP headers, can fail in several ways. Examples include exiting with a nonzero code, running longer than 30 seconds, and setting a header it isn't allowed to set: `Authorization`, `Host`, `x-api-key`, any `If-*` header, or any `anthropic-*` header. These are examples of failure, so the list isn't exhaustive.